# The CloudFormation template as a specification

Some organizations provision AWS resources only through their own tooling and never run a vendor's file. Customer-owned storage in Enterprise Frontier Safeguards (EFS), a beta on Claude Platform that places a workspace's Sealed Safety Data in your own Amazon S3 bucket, allows this. The CloudFormation template still matters on that route, as a specification to build from.

**Obtaining it.** In the Claude Console, open the **Create in AWS** step of the **Connect storage** dialog. Selecting **CloudFormation** downloads the template. Selecting **Your own tooling** afterward shows the external ID and the role ARNs, which you note down.

**Reading it.** The template contains `${…}` placeholders. Each one gets replaced with your own value, and the partition is `aws`. Every setting carries over, the bucket's lifecycle rules, S3 Inventory configurations and bucket policy among them. **Test setup**, the check that the dialog runs, compares parts of your setup against this template.

**Building the key.** The KMS key matches the template's key: symmetric, single-region, with rotation on. It lives in the bucket's AWS account and in the region where you create the bucket. Its key policy is copied from the template and does two jobs. It lets your account administer the key, and it lets Amazon S3 call `kms:GenerateDataKey` for this account and this bucket, which S3 Inventory needs in order to deliver its daily reports.

**Linking key and bucket.** The bucket's default encryption names the key by its key ARN. The other ways of naming a key don't work here: with an alias name, an alias ARN or a bare key ID, **Test setup** fails.